**Trim the experiments, protect the confirmation**

If a plan to compare many speed changes on a Claude API eval turns out too expensive, the exploratory stages are cut first. The amount protected is enough for one fresh pass over the full eval and for two rounds in which every kept change is taken out once. Setting this sum aside happens when the plan is priced, before the comparisons start. In a measured latency search it is the budget held back for the final re-run.